**The `anthropic-workspace-id` header on AWS**

`anthropic-workspace-id` is the request header that names the workspace in the Claude Platform on AWS example for Create Session, the beta Claude Managed Agents endpoint at POST `/v1/sessions`. The example fills it from the variable `$ANTHROPIC_AWS_WORKSPACE_ID`. In the endpoint's general header list it is an optional string, and the AWS example sends it.

```bash
-H "anthropic-workspace-id: $ANTHROPIC_AWS_WORKSPACE_ID"
```